How many hours should a course take when some employees need only the fundamentals and others will build tools? A learning and development manager drafting next year's plan has to put numbers on both groups.

TAMKO Building Products offers one reference point. CEO David Humphreys told Anthropic that the roofing manufacturer's AI training runs from two hours for the basics to about 40 hours for people building with Claude Code. Recurring sessions supplement that training: TAMKO holds lunch and learns every two weeks, and its most advanced users have a monthly session. The range serves a varied workforce, since Humphreys said TAMKO's people range from high school graduates running production crews to people with advanced degrees, and the company needed all of them.